**Glossary: parts of Claude Enterprise MCP tunnel release 3.0.0**

These entries describe the tunnel stack that Anthropic released for Claude Enterprise on December 15, 2026, as version 3.0.0. That release had three versioned components: one Helm chart and two images.

**`tunnel`.** The Helm chart, used to deploy on Kubernetes. In this release it was version `3.0.0`, the first published release of Helm chart 3. Its digest was:

```
sha256:0a37c8cdadc366611c92db24d0c13bb616484d036acf7454b1d275fe9d92aa17
```

**`tunnel-gateway`.** The proxy image, shipped as `v1.0.0`. It had a second job as well, because the setup component ran from this same image. The digest was:

```
sha256:c146ff0fe686494319ef97252d598165e0ae04f75ab0be15b1639bb4db176593
```

**Setup component.** A part of the stack that had no entry of its own among the release's three components. Anyone looking for the image that ran setup in 3.0.0 should look at `tunnel-gateway` `v1.0.0`.

**`tunnel-client`.** The tunnel client image, the second of the two images, shipped as `v0.4.9`.

**Reference Docker Compose file.** The file Anthropic provides for deploying with Docker Compose, the route for a Linux host. It was first published in release 3.0.0, on the same date as Helm chart 3.

**Digest.** A value beginning with `sha256:` that is published next to each component's name and version. The chart and each image had separate digests, so the chart's value, which starts `0a37c8cd`, is not interchangeable with the proxy image's value, which starts `c146ff0f`.